Usage of a research chatbot is growing, and a platform engineer named Kofi wants to run a second copy of the server behind a load balancer. The Chat SDK × Claude Managed Agents quickstart needs two changes before that is safe.

First, he swaps `createMemoryState()` for `createRedisState()` and sets `REDIS_URL`. The Chat SDK's message dedup, its record of message IDs already processed, is per-instance in memory, and Redis makes it hold across instances.

Second, he routes each conversation to one instance, using sticky sessions on the conversation ID. The turn serialization in `src/managed-agents.ts` is process-local, so one instance does not know what another is doing. Two instances streaming the same Managed Agents session would each post every reply. Both changes are required, since each covers a different piece of local state.